**Q: My Python script loops over Claude's tool runner and overwrites a variable each pass just to keep the last message. Is there something cleaner?**

Call `runner.until_done()`. When intermediate messages don't matter, this method of the Python SDK's tool runner (beta) gives you the final message directly. Here `get_weather` and `calculate_sum` are tools defined with the `@beta_tool` decorator:

```python
client = anthropic.Anthropic()
runner = client.beta.messages.tool_runner(
    model="claude-opus-5-6",
    max_tokens=1024,
    tools=[get_weather, calculate_sum],
    messages=[{"role": "user", "content": "What's 15 + 27?"}],
)
final_message = runner.until_done()
for block in final_message.content:
    if block.type == "text":
        print(block.text)
```

The result is a message whose `content` holds blocks, so check for `block.type == "text"` before printing `block.text`. The runner still executes any tools that Claude requests along the way.